**The Company Profile in Claude for Legal**

Claude for Legal is Anthropic's GitHub repository (anthropics/claude-for-legal) of reference agents, skills and data connectors for legal workflows such as in-house commercial, privacy, corporate, employment, litigation and IP work. Its plugins draw on one common description of the organization that uses them, called the Company Profile. The template for it is kept at `references/company-profile-template.md`.

The profile is written once. Whichever plugin a user sets up first creates it, and every other Claude for Legal plugin reads it. Its scope is limited to facts that stay true no matter which plugin is in use. Material that belongs to a single practice area goes into per-plugin practice profiles, which cover playbooks, review frameworks, house style and matter workspaces. Those practice profiles live alongside the shared file, in each plugin's folder.

Five fields open the template and identify the organization:

```
**Practice setting:** [Solo/small firm | Midsize/large firm | In-house | Government/legal aid/clinic]
**Name:** [Company or firm name]
**Industry:** [What the company does / the firm's primary practice areas]
**What we sell / deliver:** [Products, services, who to — or "N/A, law firm"]
**Size:** [Employee count / lawyers / relevant headcount]
```

Practice setting has four options: solo or small firm, midsize or large firm, in-house, and government, legal aid or clinic. The other fields are worded to fit both companies and law firms. Industry means what a company does or, for a firm, its primary practice areas. A firm can answer "N/A, law firm" where a company would list its products, services and who it sells them to. Size can be stated as an employee count, a number of lawyers or another relevant headcount.